**`409` conflict error in the Claude Tag API**

A `409` conflict error can come back from the Claude Tag API when another change is made while a settings request is running. It usually means that the API stored no setting from the request. The rule applies to requests that carry a `settings` object for a Slack channel or workspace. The Claude Tag API is in beta and is available to Claude Enterprise organizations only.